Cutting the longest silent stretch roughly in half, with no noticeable rise in tokens or time, is the result Anthropic measured for Claude Fable 5.2 on multi-turn coding tasks. It came from a short prompt to update the user, added by the harness after several tool-calling steps with nothing to read. That prompt is a turn-scoped system message, a beta feature (`clear_at: "next_user_message"`, `mid-conversation-system-clear-at-2026-08-21` header) that works where mid-conversation system messages are supported.